How do you get access to run Claude Managed Agents on a self-hosted server? It has to be requested, and the request goes to your Anthropic account team. First check whether one of your Claude Console organizations was already granted access. In that case, signing in to the Claude Console (https://platform.claude.com) and switching to the organization that has access is the step to take.